# How to capture request IDs on Claude Platform on AWS in Python

Responses from Claude Platform on AWS, the Anthropic-operated Claude API accessed through an AWS account, identify themselves with two headers. This guide reads both with the Python SDK's `AnthropicAWS` client, which is in beta.

**1. Ask for the raw response.** Calling `create` through `with_raw_response` returns an object that exposes the HTTP headers.

```python
from anthropic import AnthropicAWS

client = AnthropicAWS()

response = client.messages.with_raw_response.create(
    model="claude-opus-5-6",
    max_tokens=1024,
    messages=[{"role": "user", "content": "Hello!"}],
)

print(response.headers.get("x-amzn-requestid"))  # AWS request ID
print(response.headers.get("request-id"))  # Anthropic request ID

message = response.parse()
print(message.content)
```

**2. Read both headers.** `x-amzn-requestid` holds the AWS request ID, which is the primary one. `request-id` holds the Anthropic request ID, which is secondary.

**3. Parse the body.** `response.parse()` gives you the message, so code that needs `message.content` still has it.

**4. Match the ID to the audience.** AWS CloudTrail indexes `x-amzn-requestid`, so use that value when you investigate with AWS tooling or contact AWS support. Give Anthropic support the `request-id` value.

**5. Keep a history.** Anthropic recommends logging activity on at least a 30-day rolling basis, to see usage patterns and look into problems. Writing both IDs to your application log on each call means that either support team can be given the right value later. CloudTrail logging is set up within your AWS account, and enabling it grants AWS and Anthropic no access to your content beyond what is necessary for billing and operating the service.